**When a requested connector cannot be enabled anywhere**

Members may be waiting on a Connector Request for a connector that neither the API nor claude.ai can enable for their organization. This happens, for example, when the connector directory has stopped listing it or does not offer it to that organization. The Claude Platform API reference says to deny the Connector Request in this case, so that those members get an answer. The beta Connectors API marks the condition with HTTP status 400 and the error code `connector_unavailable`, with details in `BetaConnectorUnavailableErrorDetails`.